# Incident review: an expiring certificate and an archived MCP tunnel

This illustrative review concerns an MCP tunnel, the Claude Platform feature that routes traffic to MCP servers in a private network. MCP tunnels are a research preview that requires requesting access.

**What happened.** An admin noticed that the tunnel's CA certificate was close to its expiry date. Anthropic checks the inner TLS connection to the team's proxy against the CA certificates registered on the tunnel. Assuming that a new certificate called for a clean start, the admin chose **Archive** from the tunnel's row menu in the Claude Console.

**Impact.** The tunnel stopped accepting connections immediately, which cut off the route to the team's internal wiki MCP server.

**Attempted recovery.** The admin switched the tunnel list to the **Archived** filter, found the tunnel, and saw it again under **All**. Both filters keep archived tunnels visible, and this raised hopes of a quick restore. Visibility carries no such meaning: archiving is permanent. The team had to create a new tunnel, which was assigned a domain automatically.

**What should have been done.** A tunnel holds up to two active certificates so that one can replace the other without downtime:

1. On the tunnel's detail page, click **Add certificate** and register the new CA certificate alongside the old one.
2. Redeploy the proxy with the new key pair.
3. Confirm that traffic is flowing.
4. Click **Revoke** on the old certificate's row. It stays in the list with a **Revoked** badge.

**Action item.** The team's certificate renewal procedure now lists these four steps and reserves **Archive** for tunnels that will never be used again.